Before an Amazon Bedrock finetuning job for Claude is launched, its JSONL training file should be on Amazon S3. The Claude Cookbook tutorial on Claude 3 Haiku finetuning (August 2024) handles this by copying the local file into a bucket you control. In Python, you create an S3 client with `boto3` and call `upload_file`:

```python
s3 = boto3.client("s3")
s3.upload_file(dataset_path, bucket_name, s3_path)
```

Here `dataset_path` is the local dataset file, `bucket_name` is your bucket, and `s3_path` is where the file lands inside that bucket.